Human-in-the-loop approval means a person decides whether a tool call from Claude may execute. It is best built with the manual agentic loop, which you write yourself. If you stay on the Claude SDK tool runner (beta), which executes tools automatically, put the gate inside the tool's run function: return a "user declined" result instead of executing. That technique works in every SDK.